**Where does `allowManagedPermissionRulesOnly` go?**

*I put `allowManagedPermissionRulesOnly` in our repo's `.claude/settings.json`. Is that the right place, and what happens if nobody sets it?*

That file won't work, because this Claude Code key has Managed scope only. It belongs in the settings your organization deploys. It's a Boolean, and you turn it on in `managed-settings.json` like this:

```json
{
  "allowManagedPermissionRulesOnly": true
}
```

With `true`, Claude Code limits which permission rules from user, project, local and `--settings` files apply. By default the key is unset. In that state, or with an explicit `false`, Claude Code applies the rules from those four kinds of file on top of the managed rules.